**Q: Which parts of Claude Code does a BAA cover, and what encryption choices exist on the cloud platforms?**

Anthropic's enterprise guide to securing coding agents, dated November 23, 2026, says BAA (business associate agreement) coverage on Enterprise plans extends to the Claude Code CLI and to the desktop app's Code tab in local mode. That coverage applies once the HIPAA configuration is applied.

On cloud platforms, the guide lists three encryption options: customer-managed keys in AWS KMS on Amazon Bedrock, CMEK (customer-managed encryption keys) on Google Cloud, or Microsoft Foundry's Hosted on Azure option.